Claude Code routine tokens follow two extra rules when you migrate Claude API calls out of a `limited` cloud sandbox in Claude Managed Agents (beta). First, don't test a token that your code sends to a `/v1/claude_code/routines/` URL, because a valid request starts a run. Second, trusting the owner doesn't help. A routine token from a trusted organization, one whose other credentials you allow in your sandboxes, still counts as another organization's key. Any call that triggers a routine in another organization, trusted or not, has to be moved out of the sandbox.